Thinking, when enabled on the Claude API, draws its tokens from the request's `max_tokens` parameter. The tokens Claude spends on thinking are a subset of that value, not an extra allowance added on top of it. They are also counted in two other places: against rate limits, and against the context window limit, where they sit alongside every other input and output token of the request.